MCPB, the format that packages a local MCP server with its runtime, has no sandbox and does not enforce permissions. The build-mcpb skill in the mcp-server-dev plugin contrasts it with mobile app stores on this point. An MCPB `manifest.json` contains no `permissions` block, and once the bundle is installed and launched, its server process runs with the full privileges of the user.